**What is Productised, the plugin in the Claude marketplace?**

Productised is a plugin listed in the Claude marketplace on claude.com. Its tagline is "AI-Powered Inbound for Claude". The listing describes its core job as letting you create, edit and manage AI-powered lead magnets and outcomes directly from Claude, so the building and upkeep happen in the conversation itself. Its marketplace page carries an "Add to Claude" link and a list of the tools the plugin provides, among them `create_product`, `create_page` and `get_hot_leads`. The description of what it does is the listing's own claim about the product.